**SSH agent forwarding in Claude Desktop versions before 4.16336.0**

On Claude Desktop versions older than 4.16336.0, a user's SSH agent can be forwarded to the host when the entry in `~/.ssh/config` says `ForwardAgent yes`. Other forwarding settings, Kerberos delegation and `LocalCommand` apply in the same way. From 4.16336.0 on, forwarding, delegation and command settings all stay off. The program involved is the separate `ssh` run by the session's terminal, which starts whenever the built-in client connects, or when the terminal can't use the session's connection.